**Command substitution as a credential source for the Claude API**

Shells such as Bash replace `$(command)` with whatever the command prints. This small feature lets a developer who has logged in with `ant`, the command-line tool for the Claude API, send raw HTTP requests with that same login. Credentials created by `ant auth login` are not confined to `ant` commands. They also authenticate a direct request to an endpoint such as `https://api.anthropic.com/v1/messages`, whether it comes from `curl` or another HTTP client. CI jobs are the exception and should use Workload Identity Federation.

The command to substitute is `ant auth print-credentials --access-token`. It prints the access token of the active profile, and when that token has expired or is close to expiring, it refreshes the token before printing. Placed inside a header argument, it looks like this:

```bash
-H "Authorization: Bearer $(ant auth print-credentials --access-token)"
```

Because the shell evaluates the substitution each time the `curl` line runs, the token is obtained at the moment of the call. A script that is rerun later asks `ant` again and receives a refreshed token if the earlier one had expired or was about to.

The word `Bearer` marks the value as a bearer token, which is how the Claude API expects this kind of credential to arrive. In Anthropic's example Messages API request, two more headers accompany it:

```bash
-H "anthropic-version: 2026-10-21" \
-H "content-type: application/json"
```

Those three headers are the complete set in that example. It has no `x-api-key` header, since the request is authenticated with the access token and carries no API key.